**True or false? Who can call which parts of the Claude Admin API**

The Admin API manages an organization's members, workspaces, invites and API keys programmatically. Judge each statement before reading the answer.

**1. Any claude.ai organization can use it.** False. Claude Console and Claude Enterprise organizations can, and organizations on the claude.ai Team plan can't.

**2. A developer with an individual Claude Console account can create an Admin API key today.** False. The account must first set up an organization on the Organization settings page, `platform.claude.com/settings/organization`.

**3. An Enterprise organization creates its admin key in claude.ai.** True. It authenticates with an Enterprise Admin API key made there.

**4. That Enterprise key covers all the core resources.** False. Among the core Admin API endpoints, only members, invites and organization info apply to Claude Enterprise.

**5. Enterprise organizations can query usage and cost.** True. The Usage and Cost Analytics API is in beta and takes a key with the `read:analytics` scope.

**6. A Console organization can call the Spend Limits API.** False. It is Enterprise-only, along with groups, custom-role reads, Claude Academy enrollments and the Plugins API. The Claude Tag API, the project tag endpoints and the Claude Code Managed Settings API are Enterprise-only too, and those three are in beta.

**7. The IP allowlist endpoints are Enterprise-only as well.** False. They are in beta and open to both Enterprise and Console organizations.

**8. A Console Admin API key unlocks the whole Compliance API.** False. That API retrieves an organization's audit and activity data, and a Console Admin API key reaches only part of it.